**Q: I build sites on Netlify and use Claude Code every day. Is there something that gives Claude Code knowledge of Netlify specifically?**

Yes. Netlify Skills is a plugin for Claude Code, listed on the Claude plugin marketplace. Its listing says it provides comprehensive Netlify platform knowledge directly in Claude Code, so the reference material is available in the same tool where you write your code.

The plugin is a bundle of skill references, each covering part of the Netlify platform. The listing's summary names functions, edge functions, blobs, database, image CDN, forms, config and CLI among its subjects. After you install it, the skills activate automatically while you work on Netlify projects.